**I subscribed my Claude organization webhook endpoint to the user profile events and nothing has ever arrived. Did I misconfigure it?**

Silence is expected for those events. Organization webhooks are in beta on the Claude API (header `webhooks-2026-10-07`), and delivery of the two user profile events isn't live. Anthropic doesn't send either of these:

- `user_profile.enforcement_action_opened`
- `user_profile.enforcement_action_resolved`

Both concern enforcement actions, meaning restrictions or bans that Anthropic places on a user profile. You can still register endpoints for these event types, and you can build your handler from the documented event format. Because no deliveries occur, a missing user profile event tells you nothing about whether a profile has an open restriction or ban.